**Troubleshooting: Claude Code refuses to start on a machine with a `policyHelper`**

**Symptom.** Claude Code prints a reason and does not start. Interactive sessions, `claude -p`, Agent SDK sessions, background sessions and most subcommands are all affected.

**Cause.** The startup run of the `policyHelper`, the executable that computes managed settings, has failed. The refusal is intentional.

**Read the printed reason.** After a non-zero exit, it contains the helper's stderr, or its stdout if stderr was empty. After a timeout, it names the `timeoutMs` limit and shows none of the helper's output. Running with `--debug` writes the helper's stderr from every run to the debug log.

**Check each failure condition.**

- `path` breaks the path rules. It must be absolute and normalized, and on Windows a drive-letter or UNC path ending in `.exe`.
- No regular file exists at `path`. This check counts against `timeoutMs`, so an unresponsive network mount can fail the run.
- The helper exits non-zero, outlasts `timeoutMs` or never starts, for example because it isn't executable.
- More than 1 MiB goes to stdout or to stderr.
- Stdout is not a single JSON object, or `managedSettings` has a schema violation that Claude Code can't repair.

**If a remote outage was responsible,** change the helper to serve from its own cache and exit `0`.

**Related symptom: a running session has stale policy.** A background refresh follows the same `timeoutMs` and failure rules, but a failed refresh leaves the last successful policy in effect. `/status` shows the failing refresh and its reason until one succeeds.